**Keeping earlier thinking blocks after a profile mix-up**

Earlier thinking blocks can be lost when a conversation is replayed into a new Claude API message thread (beta header `message-threads-2026-08-12`), so first check whether a simpler fix applies. If `thread_not_found` appeared because a turn mistakenly carried a different user profile, omitted it, or introduced one that the first request lacked, correct the value and send the turn again. The value in question is the `passthrough` user profile ID, which belongs on all of a thread's requests unchanged or on none.